SEP-2575, "Make MCP Stateless" (created 2025-06-18, status Final), identifies one security implication for the Model Context Protocol (MCP). With no session handshake, every request must be independently authenticated and authorized. Implementations MUST ensure that removing the initialization phase does not cause authentication to be bypassed. Apart from per-request authentication, the proposal states that it introduces no additional security concerns. The current MCP specification holds the authoritative requirements.